Teachers building lesson slides with an assistant on Claude Fable 5 like the results but dislike the wait. They want to nudge a slide, see the change and nudge again. The developer worries that a lighter setting will make the output worse than what the previous model produced.

Effort is the control to adjust. On Claude Fable 5 it is the primary way to trade intelligence against latency and cost. Two signals point toward reducing it: a task finishes but takes longer than necessary, or users want a faster, more interactive style. Both apply here. Lower settings on Claude Fable 5 still perform well and often exceed what prior models achieved at `xhigh`. In Python, stepping down from the `high` default looks like this:

```python
response = client.messages.create(
    model="claude-fable-5",
    max_tokens=4096,
    messages=[{"role": "user", "content": "Simplify slide 4 for ten-year-olds."}],
    output_config={"effort": "medium"},
)
```